A studio that localises mobile games lets Claude work through long lists of dialogue strings, and the producer wants each job to come with a token allowance. The studio's service is written in C# and has so far called only `client.Messages.Create`.

Task budgets on the Claude API are the feature to reach for. The C# SDK expresses one as a `BetaOutputConfig` whose `TaskBudget` property holds a `BetaTokenTaskBudget`:

```csharp
new BetaOutputConfig
{
    TaskBudget = new BetaTokenTaskBudget { ... }
}
```

Because task budgets are in beta, the existing call path has to change. The request is sent through `client.Beta.Messages.*` instead of `client.Messages.*`, and it uses types from `Anthropic.Models.Beta.Messages`. Both that namespace and `Anthropic.Models.Messages` define a class called `MessageCreateParams`, so the developer should check that the `using` line selects the beta version, matching the client path being called.